When Claude reaches the natural end of its answer, the Messages API reports `stop_reason: "end_turn"`, the most common of all stop reasons, and the response is ready to use. In the Python SDK, a response's `content` is a list of blocks, so code gathers the text by looping over it and reading `block.text` wherever `block.type` equals `"text"`. Here `response` is the object returned by `client.messages.create`.

```python
if response.stop_reason == "end_turn":
    parts = []
    for block in response.content:
        if block.type == "text":
            parts.append(block.text)
```